**Did the Anthropic SDK stop sending `X-Api-Key`?**

*I upgraded my Anthropic SDK and my request logs no longer show an `X-Api-Key` header. Calls still succeed. What happened?*

The key moved to another header. Every Anthropic SDK release that uses Claude API version `2026-10-21`, along with the matching `ant` CLI, puts your API key in `Authorization` as a bearer token:

```text
# Before
X-Api-Key: <key>

# After
Authorization: Bearer <key>
```

Your calls keep working because the Claude API takes a key from either header. Look for `Authorization` in your logs from now on. The Foundry clients are the exception, since they send their key as `x-api-key`.